**Q: Only want user-created skills from `anthropic_skills` in Terraform, none of Anthropic's. How?**

Set the optional `source` argument, a String that filters skills by where they come from. In the Anthropic Terraform provider's `anthropic_skills` data source, providing `source` means that only skills from the specified source are returned. The value `"custom"` returns only user-created skills, and the value `"anthropic"` returns only Anthropic-created skills. For your case:

```hcl
data "anthropic_skills" "user_created" {
  source = "custom"
}
```

Swapping in `source = "anthropic"` gives the skills that Anthropic created instead. Either way, the matching skills arrive in the read-only `items` list. The provider (`anthropics/anthropic`) is beta pre-release software, so later versions may bring breaking changes.